# Design note: three ways MCP could have handled array outputs

Before proposal SEP-2106 (created 2026-01-06, Final), a Model Context Protocol (MCP) tool could place only a JSON object in `structuredContent`, the structured part of its result. The proposal discussed three designs.

**Require a wrapper object.** Arrays would have travelled inside a container such as `{ "items": [...] }`. This option was considered and rejected for four reasons. A wrapper makes responses more complex for no gain, it clashes with common API design patterns, it blocks direct schema validation of the real response structure, and JSON Schema already validates arrays well. The clash is easy to see in practice: `GET /users` on a standard REST collection endpoint yields `[{...}, {...}]`, and both the GitHub Events API and the AccuWeather Search API hand back arrays directly. Developers who bring such existing APIs into MCP meet friction when a wrapper is forced on them.

**Add arrays as a special case.** Extending `structuredContent` to accept arrays would have left the cause in place, namely that schema types were artificially limited to `type: "object"`. The proposal called this an incomplete solution.

**Allow any valid JSON Schema.** SEP-2106 chose this route for outputs. It makes all of JSON Schema 2020-12 available, it matches what the specification already claimed about JSON Schema support, and it is principled where the special case would have been piecemeal. Tool arguments are always objects, so `inputSchema` keeps `type: "object"`.

The chosen design serves a further goal: a generic JSON Schema validation library should work with no MCP-specific customization. Developers can reuse the JSON Schema knowledge and tooling that they already have, and MCP lines up with industry standards such as OpenAPI 3.1, which uses JSON Schema 2020-12.